**Our integration has always read `id` from the Compliance API's delete-project response. That's still the right field for the deleted project's ID, isn't it?**

Not anymore. In the response of Anthropic's Compliance API Delete project endpoint, `DELETE /v1/compliance/apps/projects/{project_id}`, the `id` field is deprecated, and `claude_project_id` is the field to use in its place.

Switching changes nothing about the data you get. Both fields are strings, and `id` always has the same value as `claude_project_id`, namely the ID of the Claude project that was deleted. Updating your integration means changing the field name that it reads from `id` to `claude_project_id`.